# How to review a skill or plugin submission in a Claude organization

In Claude Team and Enterprise organizations, users can submit skills and plugins they have built to the organization library. When the Publishing policy is "Requires review," each submission waits for approval. Two kinds of people can review: Owners, and anyone whose role has Libraries set to "Can manage."

1. **Open the queue.** Go to Organization settings > Plugins & skills and select the "Requests" tab. Each request lists the submitter, whether the item is a skill or a plugin, its security scan result, and its status.

2. **Inspect a request.** Opening one shows how the item will be offered, the scan result, and every file. For an update, it also shows what changed since the currently published version. Up to three possible duplicates may appear, each with a reason and a link.

3. **Weigh any duplicate hint.** A **Possible duplicate** tag means the submission resembles a skill or plugin your organization already has. The tag is visible only to reviewers, never to the submitter, and you can approve the item anyway. It needs no setup, but the check doesn't run for organizations with HIPAA, zero data retention, FERPA, or customer-managed keys.

4. **Check the scan.** On Enterprise plans with Skill and plugin security scanning enabled, each version is automatically checked for malicious content. A failed scan does block you: approval isn't possible until the author fixes the item and submits it again.

5. **Set the offering and audience.** Choose how the item is offered and whether everyone or specific groups get it. The submitter's proposal is preselected, and you can change it.

6. **Decide.** Click "Approve" to publish, or click "Request changes" and write a note for the person who submitted it.